**Q: Any concrete example of Claude Code being used for Salesforce work? How long did it take?**

Anthropic gives one from its own Revenue Operations (RevOps) team in its Enterprise AI Transformation Guide. Using Claude Code, one RevOps engineer built an entire Salesforce application in under a week. The application included an org chart solution that, according to Anthropic, would typically cost hundreds of thousands annually. Anthropic offers this as an instance of a broader result: it reports that the Revenue Operations team used Claude Code to turn work that typically takes months into a matter of days.